Someone learning Italian might choose Italian from an app's menu and then ask questions in English. The message itself gives no sign of that menu choice, so leaving Claude to infer the language from the user's words is the approach to avoid. The application already knows the selection and should pass it on directly by writing "Italian" into the standing instructions it sends with the Claude API request. That technique is interpolating the runtime language choice into the system prompt.